`SkillID` and `Version` are written differently in an Agent Skill entry of the Anthropic Go SDK. `SkillID` takes a plain string, while `Version` takes a value wrapped with `anthropic.String`. Together with `Type`, they make up one element of a `[]anthropic.SkillParams`, the list of skills for a Messages API request:

```go
skills := []anthropic.SkillParams{
    {Type: anthropic.SkillParamsTypeAnthropic, SkillID: "pptx", Version: anthropic.String("latest")},
}
```

That slice is assigned to `Skills` in `anthropic.ContainerParams`, and the request also needs a code execution tool.